How discovered brand materials are categorized, weighted by the ranking algorithm and triaged is documented in `references/source-ranking.md`. How to search for them, including queries specific to each platform, query patterns by platform and tips for getting the most discovery coverage, is documented in `references/search-strategies.md`. These two files make up the reference material that the Brand Voice plugin's `discover-brand` skill points to.